# Commit walkthrough: adding a token report to a Claude thinking agent (Python SDK)

This change touches one function in an agent built on the Claude API with adaptive thinking. `ask()` answers a single question by looping: `send()` calls `client.messages.create(...)` and returns the response, and the loop continues while Claude requests tools. All requests in one `ask()` call form a turn.

**Why.** The agent prints summarized thinking, and those summaries reveal nothing about how many tokens the reasoning used. Getting that number means accumulating usage across the whole turn, since one question can take several requests.

```diff
     messages.append({"role": "user", "content": question})
+    output = thinking = 0
     while True:
         response = send()
+        output += response.usage.output_tokens
+        if details := response.usage.output_tokens_details:
+            thinking += details.thinking_tokens
         messages.append({"role": "assistant", "content": response.content})
         if response.stop_reason != "tool_use":
             break
         ...
+    print(f"Turn: {output} output tokens, {thinking} for thinking")
```

**Placement.** Both counters start at zero above `while True:`, so each question begins fresh. They grow immediately after `send()` returns, ahead of the `break`, so the final response is included. The `print` sits after the loop.

**Fields.** `usage.output_tokens` holds the overall output count, and `usage.output_tokens_details.thinking_tokens` holds the thinking count. The walrus condition means `thinking_tokens` is read only when the details object is present.

**What the report looks like.** One run of Anthropic's two-question inventory agent on Claude Opus 5.5 printed these lines:

```text
Turn: 595 output tokens, 99 for thinking
Turn: 733 output tokens, 148 for thinking
```

The first line belongs to the question about product MUG-7 and the second to the follow-up about MUG-9. Thinking was the smaller part of output in both, though these figures come from a single run.